A corporate development manager has a list of a dozen businesses that loosely resemble an acquisition target, and she is unsure how many belong in her valuation comparison or which to drop.

The `/comps` command in Anthropic's anthropics/financial-services repository, which builds a comparable company analysis, gives both a number and a test. It calls for a peer group, the set of companies the target is measured against, of 4-6 companies. They are chosen on four criteria: a similar business model, a similar scale or market cap range, the same industry or sector, and geographic comparability. A firm that shares only the sector label but is far larger falls short on scale. The command's quality checklist repeats the requirement before delivery as "4-6 truly comparable companies."